The Claude Duet sign-in form is a password field inside the Claude app that Anthropic's agent uses when a site needs a login. It encrypts the password on the user's device with a single-use key that exists only on Anthropic's secure cloud browser machine, for that one use. The encrypted password is passed unopened to the browser, which types it into the site. Anthropic says the form is designed so the model doesn't see the password and can't save or repeat it.